Two jobs run at a meal-kit company: one audits Claude's Slack channels, and one changes their settings. Each has its own key. After someone swaps the two keys by mistake, the audit job fails with `403` and the code `api_key_scope_missing`:

```text
the API key lacks the scope this request needs: `read:claude_tag` for a read, `write:claude_tag` for a change
```

A scope is a permission that an API key carries. In the Claude Tag API (beta, Claude Enterprise organizations only), this error means the key lacks the scope that the endpoint requires. A read needs `read:claude_tag`, and a change needs `write:claude_tag`.

The fix is to use a key with the right Claude Tag scopes for each job: `read:claude_tag` for the audit job's reads and `write:claude_tag` for the other job's changes.